**Max versions per request when listing eligibility lists? Default?**

The ceiling is 1000 and the default is 20. The optional `limit` query parameter on `GET /v1/user_profiles/eligibility_lists`, the Claude API's beta List Eligibility Lists endpoint, sets the maximum number of versions in a response and accepts values from 1 to 1000.

Since versions come back newest first, a request without `limit` gives you at most the 20 most recent versions of the list named by `policy`. Send `limit=1` when you want only the latest version, or a larger value such as `limit=1000` to cover a long history in fewer requests. Only platforms approved by Anthropic can call this endpoint.